**Q: Our site has no bundler, just plain HTML. Which script tags load the Zoom Meeting SDK for Web from a CDN?**

Load five vendor scripts, which both views require: react, react-dom, redux, redux-thunk and lodash. Then add one SDK script, either the Client View file for the full-page interface or the Component View file for an embeddable meeting. Replace `{VERSION}` with the latest version of `@zoom/meetingsdk` on npm, for example `3.11.0`. These are the tags given in the Zoom plugin's zoom-meeting-sdk-web skill:

```html
<script src="https://source.zoom.us/{VERSION}/lib/vendor/react.min.js"></script>
<script src="https://source.zoom.us/{VERSION}/lib/vendor/react-dom.min.js"></script>
<script src="https://source.zoom.us/{VERSION}/lib/vendor/redux.min.js"></script>
<script src="https://source.zoom.us/{VERSION}/lib/vendor/redux-thunk.min.js"></script>
<script src="https://source.zoom.us/{VERSION}/lib/vendor/lodash.min.js"></script>

<!-- Client View -->
<script src="https://source.zoom.us/zoom-meeting-{VERSION}.min.js"></script>

<!-- OR Component View -->
<script src="https://source.zoom.us/zoom-meeting-embedded-{VERSION}.min.js"></script>
```